**Which header carries `experimental-claude-tag-2026-10-21`**

The example request for the Claude API's beta Claude Tag endpoint Get Bundle Target sends two header values, `experimental-claude-tag-2026-10-21` and `2026-10-21`. The longer value goes in `anthropic-beta`, a header typed as an array of `AnthropicBeta`. The plain date goes in `anthropic-version`, which takes a string. The endpoint marks both headers as optional.

```
anthropic-beta: experimental-claude-tag-2026-10-21
anthropic-version: 2026-10-21
```